Moving a workload between clouds does not take away the ability to get Claude answers without reasoning first. On AWS, it works through Claude Platform on AWS and Amazon Bedrock, bedrock-runtime included. On Google Cloud, both the Google managed and Anthropic managed versions of Claude Models on Google Cloud have it. Microsoft Foundry and the Claude API complete the list. On all of them, turning off thinking is a stable feature, limited to the models that allow it.